`extend/_template` is the starter directory for new breakouts in the anthropics/agent-sdk-workshop repository, Anthropic's Agent SDK workshop. A breakout is an agent folder under `02-breakouts/`, and you make a new one by copying the template there under a new name such as `my-agent`:

```bash
cp -r extend/_template 02-breakouts/my-agent
```

The edits that follow, to `config.py` and the `data/` folder, are made in the copy.